**Q: One of our clients buys Claude API access from us and doesn't use our app. Can they apply to Anthropic for ZDR from our enrollment link?**

They can't get it that way. On Claude Platform, a company that buys API access from a vendor corresponds to a `passthrough` user profile, and such a company can't get zero data retention (ZDR) through the path where end customers apply to Anthropic from a vendor's link. That application is for an established company that has a direct agreement with you and uses your product for its own internal business use, and its user profile has `access_type` set to `application`.